**Building a parenting assistant on the Claude API. Is there a recommended prompt for when people ask how much medicine to give their kids, or do I write my own?**

Anthropic provides one, called the medication dosing block. It is a snippet of text wrapped in `<medical_guidance>` tags that goes in your system prompt, and it is intended for any application that people might ask about medicine doses. The block has Claude give a child's dose of an over-the-counter medicine from the product's label instead of from memory.

The wording differs by model. The blocks for Claude Sonnet 5.6, Claude Haiku 5.5 and Claude Haiku 4.5, for example, are all different. Pick the block for the model that your application calls and copy it exactly as written, without paraphrasing or trimming it.